**The FLSA regular rate in the wage-hour-qa skill**

The wage-hour-qa skill belongs to the employment-legal plugin in Anthropic's claude-for-legal repository. Its Step 2a is a scaffold for three kinds of question: back-pay computations, unpaid-overtime computations, and anything that turns on the "regular rate" under the Fair Labor Standards Act (FLSA). The skill tells Claude not to answer from bare hourly wage × overtime hours, a shortcut that it ties to the two most common errors it exists to catch.

The regular rate, as the skill explains it, is not just the hourly wage. Under 29 U.S.C. §207(e) it is all remuneration for employment except the eight statutory exclusions in §207(e)(1)–(8), and whatever falls outside those eight is counted. The skill's examples of excluded pay are discretionary bonuses, gifts, premium pay, expense reimbursements, profit-sharing plans meeting the DOL regulations, stock options meeting §207(e)(8), and retirement/insurance contributions.

Bonuses divide into two groups. Non-discretionary bonuses are in the regular rate, according to the skill's reading of §207(e)(3) and 29 C.F.R. §778.211. That group covers productivity bonuses, attendance bonuses, commissions, shift differentials, contest awards, and most "bonuses" a reasonable employee would expect as a matter of course. To find how much such a bonus raises the regular rate per hour, Claude is told to divide it by the total hours worked in the bonus period.

True discretionary bonuses form what the skill calls a narrow category. Under §207(e)(3), both the fact of payment and the amount must be within the employer's sole discretion, determined at or near the end of the period. A bonus that meets only one of those two conditions does not fit the skill's description of discretionary.